**I come from message-queue work and went looking for credit-based backpressure in MCP Events. Did I miss it?**

You didn't. The revision of the MCP Events extension defined in SEP-3415 (created 2026-10-05, Final) has no protocol-level flow control, neither credit-based nor token-based. The reasoning is about where the bottleneck sits. LLM inference dominates an MCP event pipeline, since processing one event may take seconds to minutes of model time, and delivery rates from typical upstream sources are negligible by comparison. The system is therefore bound by the consumer, not the producer. The SEP acknowledges one gap: a push client reconnecting with a stale cursor may receive a large backlog burst with no protocol-level bound.